A new hire at a patent and trademark firm opens a client folder and wants to know what the main record will tell him and in what order. In the matter-workspace skill of the ip-legal plugin (Anthropic's claude-for-legal repository), that record is `matter.md`, written from a fixed template.

At the top sits a work-product header that differs by role, set according to `## Outputs` in the plugin config and `## Who's using this` in the practice-level CLAUDE.md. Then come four fields:

```markdown
**Slug:** [slug]
**Opened:** [YYYY-MM-DD]
**Status:** active
**Confidentiality:** [standard / heightened / clean-team]
```

Six sections follow: Parties, Matter type, Key facts, Matter-specific overrides, Related matters, and Notes on confidentiality. Parties names the client and the counterparty or counterparties, and Related matters gives each connected slug with one line on the link.